**My inputs are screen recordings, not pictures. Does the container approach for vision still apply?**

*Every example I've come across talks about charts, so I figured it was for stills only.*

It applies to video too. In the recommended setup for Claude Fable 5.1 vision work, the model runs as an agent with access to a container, and that container holds the raw images or the raw videos, whichever your input is. Put your recordings there in raw form and add basic image-processing libraries such as PIL and OpenCV. Charts come up often because dense charts are a common example of a complex visual input, the kind where Claude Fable 5.1 does best when it can analyze, crop, and visually verify in repeated steps.